Marguerite runs a small bakery and has used Artifacts in Claude before. This morning, in the Claude desktop app, she asked how her flour cost feeds into the price of a loaf. A diagram showed up in the middle of the reply, and she kept looking for a side panel to find the "real" copy.

What she received is an inline visual, a diagram, chart or tool that Claude draws as part of its answer. It sits in the flow of the conversation and not in a side panel. For someone who knows Artifacts, it is the lighter version. Marguerite can read the text, look at the diagram in place and keep chatting. If she later wants to reopen the interactive version or share it, she asks Claude to turn it into an artifact.

Inline visuals are in beta on all plans, on web and desktop but not yet mobile.